# Configuration review: draft Bedrock Mantle settings for Claude Desktop on 3P

An administrator submitted these key and value pairs for Claude Desktop on 3P (third-party inference), with **Inference provider** set to **Bedrock Mantle**. The draft contains no other keys.

```text
inferenceBedrockRegion        us-east-1
inferenceBedrockBearerToken   <token>
inferenceBedrockBaseUrl       https://bedrock-mantle.us-east-1.api.aws
inferenceBedrockProfile       <profile name>
inferenceBedrockServiceTier   priority
```

**`inferenceBedrockRegion`: keep.** This string key, available since version 1.2581.0, names the AWS region for the Bedrock runtime endpoint.

**`inferenceBedrockBaseUrl`: fix.** The value replaces the default `bedrock-mantle.<region>.api.aws/anthropic` endpoint, so it has to be the full SDK base URL with the `/anthropic` path. The corrected value is `https://bedrock-mantle.us-east-1.api.aws/anthropic`. The setting is optional, so removing it and keeping the default also works.

**`inferenceBedrockProfile`: remove.** Mantle shares the `inferenceBedrock*` names, but only the region, bearer token and base URL keys take effect. The profile key is ignored, as are `inferenceBedrockSso*`, `inferenceBedrockAwsDir` and `inferenceBedrockAwsCliPath`.

**`inferenceBedrockServiceTier`: remove.** `priority` is a valid value for this enum (since 1.5186.0), whose other value is `flex`. The tier is sent as the `X-Amzn-Bedrock-Service-Tier` header and is left unset for on-demand. The Mantle provider ignores the key, so this line does nothing here.

**`inferenceModels`: missing and required.** Model discovery is unavailable because Mantle has no model-list endpoint. Add at least one **Model list** entry under **Models** in the in-app configuration window.